Ingrid launched six Claude Code helpers on a documentation site migration. Five have gone quiet, and her terminal now shows only some of their names plus a line reading `2 idle agents`. She needs to reach one that is not listed.

She is using an agent team, an experimental Claude Code feature turned on with `CLAUDE_CODE_EXPERIMENTAL_AGENT_TEAMS=1`, where a lead session coordinates teammates listed in the agent panel below the prompt input. When more than three teammates are idle at once, the rows beyond the first three collapse into one row that counts them. Five idle teammates leave three visible rows and the `2 idle agents` row.

To see the missing names, Ingrid selects that row and presses Enter, which expands it. Pressing Esc collapses it again. Working teammates, like her sixth, keep their own rows, and so does whichever teammate she is viewing.